**Q: Some of the operations on my MCP server take ages to finish, and I'd rather they ran asynchronously. Does the protocol have anything official for slow jobs, or am I rolling my own?**

There is an official option. The Tasks extension of the Model Context Protocol (MCP) provides asynchronous task execution for long-running operations. Its identifier is `io.modelcontextprotocol/tasks`.

Because Tasks is an extension, it is opt-in. A client uses it only if both the client and your server declare support in the `extensions` field of their capabilities. To see whether the clients you target support it, check the Tasks column of the community-maintained MCP Extension Support Matrix, where Microsoft Agent Framework, for example, is listed with partial support.